**Q: We already set our preferences for ClaudeBot ages ago, so Claude's browser agent is covered by that too, yes?**

No, the two are independent. Your preferences for Anthropic's robots, the crawlers and fetchers such as ClaudeBot, Claude-User, and Claude-SearchBot, are one decision. Allowing or disallowing Claude-Agent traffic is another. Claude-Agent is the token carried by Anthropic-hosted browsers that some Claude products, including Claude Duet, use to complete tasks at a user's direction. You manage each one separately, so you can, for example, keep your ClaudeBot preference as it is and still allow or disallow Claude-Agent. To identify Claude-Agent traffic, match that token in the User-Agent header and check the source IP against https://claude.com/.well-known/sail.